**I'm new to this and trying to follow the Zoom plugin's Android Video SDK example. Do I initialize the SDK first and then ask for the token right before I join? That's what I assumed.**

Not in this example. In the Android session join pattern from the Zoom plugin's Video SDK skill (a partner-built Claude plugin in anthropics/knowledge-work-plugins), fetching the token is the very first line of `joinVideoSession`, ahead of SDK initialization:

```kotlin
val token = tokenApi.getVideoSdkToken(sessionName, userName)
```

The value is held while the SDK initializes and the listener is attached, then handed to the join call as a named argument:

```kotlin
val joinResult = videoSdk.joinSession(
  sessionName = sessionName,
  userName = userName,
  token = token
)
```

Notice that the same `sessionName` and `userName` that were used to request the token are the ones passed when joining.